**Raising effort: a pitfall for status displays**

Effort carries a side effect for applications that use progress updates, the beta Claude API feature that exposes the short notes written between tool calls. As effort goes up, supported models such as Claude Sonnet 5.6, Claude Opus 5.6 and Claude Mythos 5.1 write those notes less often. An interface that shows them to users therefore has less to display after the increase. Developers who need higher effort and regular notes can request updates in the system prompt.